A ticketing company runs its event chatbot from two services, one in Go and one in PHP. An engineer copied the field names for reused tokens from raw API examples and cannot find them under those spellings in either SDK.

Claude prompt caching reports activity in the response's `usage`. On the Claude API the fields are `cache_creation_input_tokens`, counting tokens written to a new cache entry, and `cache_read_input_tokens`, counting tokens retrieved from the cache. The SDK languages spell them differently:

- Java and PHP: `cacheCreationInputTokens` and `cacheReadInputTokens`
- C# and Go: `CacheCreationInputTokens` and `CacheReadInputTokens`

The Go service therefore reads the capitalized names, and the PHP service reads the lower-camel-case ones. If both values are 0 on a request marked with `cache_control`, the prompt was not cached, likely because it is shorter than the model's minimum.